# Design note: an MCP server with a very large catalog

**Context.** Our Model Context Protocol (MCP) server exposes many tools and a large tree of file-backed resources. This note records which items in the MCP roadmap last updated 2026-11-16 bear on that design. Both fall under "Improved Primitives", priority area 4, which sits between "Agent Identity and Enterprise-Ready Security" (area 3) and "Improved SDK Developer Experience" (area 5).

**Progressive discovery.** The maintainers report hearing repeatedly from the community that servers need more options for guiding clients through large sets of tools, resources and other primitives. In response, a dedicated effort called progressive discovery is starting in the Core Primitives Working Group, a group that is forming during this roadmap period. The idea is that a client learns a server's tools and resources as it needs them, without ingesting the full catalog up front. The effort is to define what an experimental server-side discovery mechanism would look like. It is also meant to have a defined interaction with the caching work in the priority area "HTTP-Native Transport Unification and Hardening".

**File-like resources.** A separate group, the File Uploads Working Group, continues its work on scoped file operations and on filesystem-like semantics for resources. The two semantics named are range reads and hierarchical listing, and the second is relevant to our resource tree.

**Decision.** We will follow both efforts and avoid scheduling features that depend on them. The roadmap expresses current thinking rather than firm commitments: priorities may shift, and items may be delivered differently than described or deferred. Progressive discovery is also framed as experimental.